Every morning, the plugin audit report at a shipping firm lists the same Claude plugin. Its scan ended in an error with no reason given. The developer who maintains the job suspects a bug in her code or a scan that will clear if she waits.

Neither explains it. Her job uses the Plugins API for Claude Enterprise and flags any plugin whose `content_scan.status` is `errored`, which is a recommended test because such a scan has no `assessment`. When an `errored` scan has a `null` `reason`, that result stays for as long as the compliance configuration that prevented the scan is in place.

The repeated flag is therefore the expected outcome of the test. She should plan for this plugin to appear on every run of the job while that configuration remains.